**My teammate's Python script gets our organization's details with `retrieve()`. I assumed Go would just capitalize it to `Retrieve`. Is that right?**

Go uses a different verb for this call. Organization info comes from the Claude Platform Admin API endpoint `GET /v1/organizations/me`, and the two SDKs name the method differently.

In the Python SDK:

```python
org = client.beta.organization.retrieve()
```

In the Go SDK:

```go
client.Beta.Organization.Get(ctx)
```

So the Go method is `Get`, it sits directly on `client.Beta.Organization`, and it takes a context as its argument. When translating the script, swap `retrieve()` for `Get(ctx)` on that line. Both SDKs carry the Admin API in releases from August 26, 2026 on.